Nadia leads a team at a ticketing company where the data scripts are written in Python and the web backend in TypeScript. Both groups want to call Claude, and she needs the correct package name for each.

Anthropic's Python SDK is the package `anthropic`, installed with pip:

```
pip install anthropic
```

Anthropic's TypeScript SDK is the package `@anthropic-ai/sdk`, used with Node and npm:

```
npm install @anthropic-ai/sdk
```

If her engineers take the Claude Academy course Claude Platform 101, they will meet both. Most demos use the Python SDK, while the lessons "Your first API call", "What is tool use?" and "Building with Claude Code" use the TypeScript SDK. Nobody has to be an expert in either language, but each learner should be able to follow along and run a script.